**Q: I figured `path_prefix` was a plain string match. Can I pass `/notes` to list both my notes and notes-archive folders?**

That won't work. When listing memories in a Claude Managed Agents memory store (beta), `path_prefix` scopes the results to one directory. The value must end with `/`, and it matches whole path segments. So `path_prefix=/notes/` returns `/notes/todo.md` and leaves out `/notes-archive/todo.md`. In the Python SDK:

```python
page = client.beta.memory_stores.memories.list(
    store.id,
    path_prefix="/notes/",
)
```

To cover both folders, make a second call with `/notes-archive/`, or list from a common parent directory such as `/`.